**Q: New to the Claude API here. What values can effort take, and how do I choose among the everyday ones?**

Effort, the parameter that governs how many tokens Claude spends on a response, has five levels: `low`, `medium`, `high`, `xhigh` and `max`. For the first three:

- `low` is the most efficient, saving many tokens at some cost in capability. It fits simpler tasks that need top speed and the lowest cost, such as subagents.
- `medium` is the balanced option with moderate token savings, suited to agentic tasks that weigh speed, cost and performance together.
- `high` spends whatever tokens the task needs for excellent results, as in complex reasoning, difficult coding problems and agentic tasks.

Treat this as a general guide; where your model's own effort recommendations differ, follow them.